**Two settings for the write tool**

Just two things about the write tool can be configured for a Managed Agents agent on Amazon Bedrock: its availability to Claude and the approval rule for its calls. The first is set with `enabled` and the second with `permission_policy`, and neither is required. With the Anthropic Terraform provider, both go in the `anthropic_beta_bedrock_agent` resource, inside the block whose full path is `tools.agent_toolset_20260401.configs.write`.

```terraform
write = {
  permission_policy = { always_allow = {} }
}
```